**Am I right that Cove's AI can change one part of an answer without regenerating the whole thing?**

Yes. In Cove, the visual workspace built on Claude models, the AI can make precise edits without having to re-stream a whole answer, meaning it does not need to write out the full response again. Editing also runs in both directions: the user and the AI can each edit all content in the workspace, which lets them build off each other's ideas. Cove additionally suggests many possible next steps at every step, a feature intended to keep users from getting stuck.